At a university lab, a few postgraduates like to install configuration profiles on their Macs themselves. The lab's administrator manages Claude Desktop through MDM (device management software) and wants that system to be the only thing that installs profiles, so far relying on a reminder email.

Apple has a restriction for this, and it belongs in a managed Claude Desktop deployment on macOS. She sets `allowUIConfigurationProfileInstallation` to `false`:

```xml
<key>allowUIConfigurationProfileInstallation</key>
<false/>
```

That leaves profile installation to the MDM. Two conditions matter for her lab. The restriction applies on macOS 13 and later, so she checks which version each Mac runs. It also stops users from installing certificates themselves, so she tells the postgraduates about that side effect before she pushes the setting.